`lbo-model` is a skill included in the Model Builder plugin for Claude. It is meant to be used when completing LBO (Leveraged Buyout) model templates in Excel. The plugin's marketplace listing names three settings for that work: private equity transactions, deal materials and investment committee presentations. The skill is one of six that Model Builder includes.